**Text and image tokens after leaving a 4.x model for Claude Sonnet 5.6**

Text and image tokens both call for a larger budget on Claude Sonnet 5.6 when the previous model was Claude Sonnet 4.6, Claude Sonnet 4.5, Claude Sonnet 4, or Claude Haiku 4.5. Teams coming from those four models also update any code that rescales image coordinates. A broader check applies to everyone, including teams on Claude Sonnet 5.5, Claude Sonnet 5, and Claude Haiku 5.5: take a few whole requests and compare their token usage.